**The AWS SDK's default credential chain on a self-hosted server**

The AWS SDK's default credential chain supplies the credential with which a self-hosted Claude Managed Agents server signs its Amazon Bedrock calls (`inference.provider` set to `bedrock`). Whatever the chain finds on the host is what the server uses. That can be a task role or a pod identity, and on a workstation it can be `AWS_PROFILE` or `AWS_ACCESS_KEY_ID`. Separately, you must enable the models that you use in the AWS account.